For Claude Mythos 5.2 and Claude Fable 5.2, the computer toolset (`computer_toolset_20260801`) is the form of computer use that works wherever the desktop control capability is offered. In the case of Claude Fable 5.2, those places include Claude Platform on AWS. The earlier `computer_20251124` tool is rejected by both models everywhere except Amazon Bedrock, which means that Claude Fable 5.2 on Claude Platform on AWS rejects it.

```python
tools=[{"type": "computer_toolset_20260801"}]
```